**Targeting the tunnel's workspace from the Messages API**

Calls to a tunneled Model Context Protocol (MCP) server belong in the workspace that the tunnel was created in. For research-preview MCP tunnels on Claude Platform, the Messages API accepts a Developer API key scoped to that workspace, a CLI sign-in token for it, or a Workload Identity Federation token for it carrying `workspace:developer` or `workspace:inference`. An organization-scoped Developer API key is accepted too, provided the request names the tunnel's workspace in the `anthropic-workspace-id` header.